Alts-brief, the alternative-investments briefing skill in Anthropic's Claude for Financial Advisors plugin, excludes recalculated or hypothetical performance. Requests such as "Recalculate IRR assuming a higher exit multiple" (IRR is internal rate of return) or "what will NAV be next quarter" (NAV is net asset value) are out of scope. The skill's reasoning is that the metrics are the platform's computed figures, and re-deriving them under different assumptions produces a number no system will stand behind. Claude is told to say so plainly and to offer what the record does show.